# Pull request: move agent creation out of the ticket worker

**Summary.** Our Python worker uses Claude Managed Agents (beta) and has been creating an agent, the persisted configuration that sessions reference, for every ticket. This change creates it once and reuses it.

**Why.** Calling `agents.create()` per invocation had three costs:

- Orphaned agents piled up, one per ticket.
- Each run waited on the create latency and gained nothing from it.
- Versioning was useless to us. With a fresh agent each time we could not roll back a change that regressed or A/B test two versions side by side.

**Setup script, run once.** Here `client` is the Python SDK client, and `load_id` and `save` are our own config helpers.

```python
agent_id = load_id()
if agent_id is None:
    agent = client.beta.agents.create(
        model=MODEL,
        system=SYSTEM_PROMPT,
        tools=TOOLS,
        # other agent fields omitted
    )
    save(agent.id, agent.version)
```

**Worker, run for every ticket.** The runtime path now loads the ID and starts a session.

```python
agent_id = load_id()
session = client.beta.sessions.create(
    agent=agent_id,
    # other session fields omitted
)
```

**Where the ID lives.** The script writes it to a config file. An environment variable or a secrets manager would serve equally well.

**Alternative considered.** We could define the agent as a version-controlled file and sync it with the `ant apply` CLI command, which records the ID in `claude-lock.json`. The worker would keep the same shape under that approach: load the ID, then call `sessions.create()`.